For a Claude Console organization that sits under a parent organization, the route to the Compliance API depends on which terms it has accepted. Without Enterprise Frontier Safeguards (EFS), Claude Console offers it no switch, so the request goes to the parent organization's manager or to the account team. Where the EFS and Enterprise Data Controls terms have been accepted, that acceptance has already enabled the API, and the usual setup steps don't apply.